# Questions and answers on Asana REST API pitfalls

These answers follow the asana-api skill's reference in Anthropic's claude-tag-plugins repository.

**Why should a file's original name stay out of a curl upload to `POST /attachments`?**
Curl treats `,`, `;` and `"` in a name as further files and options. The reference therefore rules out `file=@NAME` and the original name in `filename=`. The file goes on stdin with a plain typed name, as in `-F "file=@-;filename=report.pdf;type=application/pdf"`. If someone else named it, `find DIR -type f` (which skips symlinks) supplies the path for `$f`, and the command reads `< "$f"`.

**How is a new webhook confirmed?**
After `POST /webhooks` with `resource`, `target` (an HTTPS URL) and optional `filters`, Asana sends the target a handshake `POST` bearing `X-Hook-Secret`. The target echoes that header back with `200`. From then on, deliveries include `X-Hook-Signature`, which is an HMAC-SHA256 of the body.

**Why did an entire `POST /batch` call return `429`?**
The whole batch gets `429` if any of its actions would exceed limits. A batch holds up to 10 sub-requests in `data.actions[]`, and each counts separately against the per-minute and concurrent request limiters. A successful call returns `{status_code, body, headers}` entries in request order.

**Which date format does each field take?**
`due_at` is an ISO 8601 timestamp, while `due_on` and `start_on` are `YYYY-MM-DD` dates. The filters `completed_since` and `modified_since` accept ISO 8601 or `now`.

**Where does formatted text go?**
Plain `notes` and `text` are unformatted. Tasks use `html_notes` and stories (comments and activity) use `html_text`, limited to Asana's HTML subset and wrapped in one `<body>…</body>`.